**Timing and shell setup for a larger read limit on Compose**

Idle sessions and stopped sandboxes come before recreating a self-hosted Claude Managed Agents server on Docker Compose; otherwise sessions can be interrupted or unsaved memories lost. The shell matters as well. It must have no proxy, `SSL_CERT_`, `CMA_`, or `ANTHROPIC_` variables set, and the command must reuse the stack's original `-f` options or `COMPOSE_FILE` value. To raise the event read limit, give the server's service, `cma-server`, a memory limit of at least 6 GiB in `docker-compose.yml`, recreate it, and look for `healthy` in the second command's output:

```bash
docker compose up -d --force-recreate cma-server
docker compose ps cma-server
```